**`constraints/run.managed.requireInvokerIam` and Claude apps gateway deploys**

`constraints/run.managed.requireInvokerIam` blocks the `--no-invoker-iam-check` flag when you deploy Claude apps gateway to Cloud Run, and the rejection reads `invoker_iam_disabled is not currently available`. The fallback is `--allow-unauthenticated`, which grants `allUsers` the `run.invoker` role; keep `--ingress` set so the service stays limited to the corporate network. A second constraint can stop that as well: Domain Restricted Sharing, enforced through `constraints/iam.allowedPolicyMemberDomains`. With both blocked, run the gateway on GKE, which exposes it at the network layer and needs no `allUsers` binding.